**Do tool names matter if Claude is searching for them anyway?**

*Ours are terse, like `mk_iss` and `post2`, with one-word descriptions. I figured the tool search tool on the Claude API would sort that out.*

Names and descriptions are what the search runs against, along with argument names and argument descriptions, so cryptic ones leave little to match. Rename tools clearly and descriptively, and put in each description the keywords your users would use when they describe the task. Adopt consistent namespacing too: prefix each name by service or resource, such as `github_` or `slack_`. With `github_create_issue` and `github_list_issues` in place of `mk_iss` and its siblings, a single search for the prefix matches the whole group of GitHub tools.